New commits can reverse finished work when a codebase is modernized while developers are still changing it. A CI/CD gate that stops commits from undoing an already modernized partition addresses this. Two practices accompany it: dividing the code into logical partitions starting from the leaves and moving inward, and freezing and modernizing a single partition at a time. Anthropic's forward deployed engineers say in their September 2026 guide that they have seen this combination work for an in-place uplift, a same-stack version bump.